An engineering manager, Aisha, has a team split across MacBooks, Linux workstations and Windows laptops. She wants everyone's Claude Code shell commands to run under operating system limits on file writes and network connections, and she would rather not depend on each person remembering to enable it.

Claude Code's Bash sandboxing provides those limits, and it runs on macOS, Linux and WSL2. The Mac and Linux users can use it on their own systems. The Windows users need to run Claude Code in WSL2 to get it. On Linux and WSL2, two packages have to be installed before turning it on with `/sandbox`.

Sandboxing is off until someone turns it on, but an organization can require it for a team, which covers Aisha's second wish. It isn't a security boundary; limiting what Claude Code itself can reach takes a container or virtual machine.